**Glossary for Messages API requests to Claude Sonnet 5.6**

Five terms cover most of what a request to `claude-sonnet-5-6` may and may not contain.

**Adaptive thinking.** A mode in which the model determines for itself when to think and how much. Claude Sonnet 5.6 supports no other thinking mode. A request either sets the thinking type to `"adaptive"` or leaves out `thinking` (`Thinking` in C# and Go). Switching thinking off and setting a thinking budget are both unavailable.

**Effort.** The level set inside `output_config`, as in `output_config={"effort": "low"}` in Python. It is the one request parameter that affects how much Claude Sonnet 5.6 thinks. At `low`, the model thinks less and can skip thinking when a request is simple, but it also checks its work less.

**Forced tool use.** A tool choice of `any` or `tool`. Either value can draw a 400 error from Claude Sonnet 5.6, which takes only `auto` and `none`. A request that depended on forcing needs an alternative to forced tool use.

**Prefill.** An assistant turn that the caller writes and places last in `messages` (`Messages` in C# and Go). Claude Sonnet 5.6 doesn't allow it, and a request that ends this way can fail with a 400 error.

**Earlier turns.** The conversation content that precedes the thinking blocks you send back in a multi-turn exchange. Claude Sonnet 5.6 expects that content exactly as it was. An edit to anything ahead of those blocks can produce a 400 error.